At a regional bank, plugins for Claude are managed by an admin, and Tomasz, a contract UX researcher, can't find the one a colleague recommended for summing up interviews. He assumes that he has to wait for the admin before he can start on his transcripts.

He doesn't. The recommended add-on is the Design plugin for Claude Cowork, a bundle of skills for research synthesis, handoff specs, design critique and accessibility review. Its `/research-synthesis` skill is a starting point that is already structured to cluster observations and pull supporting quotes. For interview synthesis the plugin is optional: when an admin manages plugins and it isn't available yet, Tomasz can skip that step. A plain prompt works without it. He gives Claude access to his transcript folder in the Claude desktop app and asks for 5-7 themes, attributed verbatim quotes and open questions.